**Permanently ending an Anthropic API key**

When an API key should never work again, the beta Organization API from Anthropic has a permanent option alongside its temporary one. Disabling a key lasts only until the key is re-enabled, whereas revoking it shuts it off for good with no way to reverse the step. The irreversible action is the Revoke API Key endpoint, reached by sending `POST /v1/organizations/api_keys/{api_key_id}/revoke` with the ID of the key in place of `{api_key_id}`.